**The three jobs of a report adapter**

A report adapter feeds a nonstandard run directory to the full viewer (`build-report.mjs`) in the claude-api skill's `/claude-api hillclimb` eval loop. It has three responsibilities:

1. Assemble `Turn[]` from the raw content blocks.
2. Compute `RepResult.perf` from `usage`.
3. Declare the metrics.

The finished adapter is handed to `render()` directly. The lite builder, `build-report-lite.mjs`, does not have this feature.